**Q: In the Cookbook's Deepgram interview-questions example, the WAV file gets uploaded to Claude and Claude listens to it, right?**

No, Claude never receives the audio in that example. The Claude Cookbook's Deepgram notebook (published April 10, 2024, written in Python) sends the audio file to Deepgram, a third-party service, which performs the speech-to-text step. What goes to Anthropic for analysis is the resulting text transcript. The notebook reads that string from Deepgram's saved JSON output and places it in an ordinary user message:

```python
message_text = get_transcript(transcription_file)
formatted_messages = [{"role": "user", "content": message_text}]
```

Here `get_transcript` is the notebook's own helper function, which loads `transcript.json` and returns the transcript text. The `formatted_messages` list is then passed to `client.messages.create`, so Claude's interview questions are based on the words that Deepgram transcribed.